**A Mac asks for a password you don't have**

A grants officer is drafting a report in Claude Desktop, signed in to Claude for Government, when her Mac displays: **An update is ready to install. Claude is trying to add a new helper tool.** It wants an administrator's credentials, and she is not an administrator.

The request comes from macOS, which can ask a non-administrator for those credentials before a Claude Desktop update installs. She can click **Cancel** and keep working. She will be asked again later.

On Claude Desktop 18.57950.0 or later, she may first see **Claude needs an administrator to update** or **Update with admin password**, and macOS asks for credentials after she starts the update from there.

Her IT team can deal with the message, and the remedy depends on whether one person or several people use the Mac.